An open-source maintainer wants to reuse a few files from Anthropic's tool for managing organizations with Terraform. He keeps a list of the license behind every piece of outside code and needs to know whether one entry covers the whole repository.

It does not. The Anthropic Terraform provider, in the GitHub repository anthropics/terraform-provider-anthropic, is licensed under the Apache License, Version 2.0, except for files whose header names another license. The `LICENSE` file covers the Apache terms.

The README names two further cases. Files with HashiCorp's copyright header are licensed under the Mozilla Public License 2.0. Files with the Go Authors' copyright notice contain code adapted from the Go standard library, which is under a BSD 3-Clause license. He opens each file that he plans to reuse, reads its header, and records the license that applies.